**Delegated work stays under review**

Omar wrote a Claude Code subagent for database migrations and set `permissionMode` in its frontmatter. His main session runs in auto mode, where a classifier model reviews actions instead of him, and the setting appears to do nothing. That is correct: in auto mode, any `permissionMode` in a subagent's frontmatter is ignored.

When Claude starts a subagent with the Agent tool, the classifier checks it at three points:

1. Before it starts, the delegated task description is evaluated, so a dangerous-looking task is blocked at spawn time.
2. While it runs, each action follows the parent session's decision order, with the same block and allow rules.
3. When it finishes, the classifier reviews its work and final report before the parent reads the report. Agent team teammates are excluded from this third check.